The Model Context Protocol (MCP) Antitrust Policy leaves participants free to compete. Nothing in it prohibits or limits their ability to make, sell or use any product, or to compete in the marketplace in other ways. Its guidance on complying with antitrust law is general only, so a participant with a specific question should take it to their own legal counsel.